**How does Qodo's Claude Code plugin pick which coding rules apply to a task?**

It uses semantic search. The skill responsible is called qodo-get-rules, and its job is to fetch the coding rules most relevant to the current task. When code is about to be written, edited, or refactored, the skill queries Qodo's rules database and returns the applicable standards, ranked by relevance. Each returned rule also has a severity level. The lookup can be started by hand before a coding task with this command:

```
/qodo-get-rules
```